**Q: Do I need a separate copy of our Claude Desktop on 3P token script for each environment? I assumed the app can't pass it any flags.**

One installed script is enough. A credential helper, the executable that prints the inference token, receives no arguments by default, but Claude Desktop on 3P passes them once you set `inferenceCredentialHelperArgs` to a JSON array of strings. Each entry becomes one argument, in order and exactly as written, so users in different environments or tenants can share the script.

```json
{
  "inferenceCredentialHelper": "/opt/corp/bin/corp-cred-helper",
  "inferenceCredentialHelperArgs": ["--environment", "production"]
}
```

This configuration runs `/opt/corp/bin/corp-cred-helper --environment production`. Don't put secrets in the array, because the arguments appear in the diagnostic report and other processes on the device can see them.